A team whose Amazon S3 bucket sits outside `us-east-2` might expect to review access in the bucket's home region. For a bucket used with Enterprise Frontier Safeguards (EFS), which is in beta on Claude Platform, the place to look is `us-east-2` regardless. To see who reaches the bucket, switch to that region in AWS CloudTrail and open the view named **Event history**.